Progress updates on Claude Platform are notes that Claude writes between tool calls, and their beta display setting on the Messages API keeps reasoning hidden. Two neighboring options cover needs that this setting does not. A summary of the thinking is the choice when the app should show Claude's reasoning too. Thinking titles are the choice when the app needs a status line during the time that Claude is thinking.